Whether a Claude Code engine on an SSH host goes on checking file paths against outdated rules depends on whether Claude Desktop has told it to stop. An engine that never got the message, such as one whose Claude Desktop app is disconnected, continues to use the old list. A reachable engine is told to drop its own checks after Claude Desktop reads the update. This is how SSH remote sessions handle an edit to `allowedWorkspaceFolders` or its read-only entries.